**Async calls stall while Claude streams are open: a Java executor mistake**

Imagine one fixed pool of 4 threads handed to an Anthropic Java SDK client for both its completion executor (`completionExecutor`) and its stream handlers. Four open async streams could hold all four threads, since a stream keeps its thread until it ends, and other async Claude API calls would be delayed. The same bounded executor must not fill both roles. The client-wide setting for stream handler threads is the builder method `streamHandlerExecutor`.

```java
AnthropicClient client = AnthropicOkHttpClient.builder()
    .fromEnv()
    .streamHandlerExecutor(Executors.newFixedThreadPool(4)) // not also passed to completionExecutor
    .build();
```